Two questions can follow a plugin release in a Claude Enterprise organization: if the upload failed, were the files kept anyway, and if it succeeded, are members receiving it? The Plugins API answers each through a field on the plugin object. For the first question you must prepare ahead, saving the plugin's `latest_version_id` before sending the upload. For the second, read the plugin after the upload and see whether `served_version_id` equals the `id` in the upload's response.